# Five mistaken assumptions about Claude sign-in tokens

Developers who have integrated other identity providers often bring habits that don't fit signing in with Claude, which is a Beta Service.

**"The access token tells me who signed in."** It doesn't. The token response does include an `access_token` (`token_type` is `Bearer`, `expires_in` is `3600`, so one hour) and the granted `scope`, but sign-in makes no use of that token. The person's details travel in the ID token.

**"The same person has the same `sub` everywhere."** The `sub` claim is pairwise. It stays stable for one Claude account inside one OAuth app, and each other app gets a different value, even an app from the same developer. It is an opaque, case-sensitive string of at most 255 ASCII characters and shouldn't be parsed.

**"An unverified address shows `email_verified: false`."** The claim is `true` or missing, and never `false`. It needs the `email` scope, and a missing claim at sign-in means the app treats the address as unverified. It is `true` after a Google sign-in where Google reports the address as verified, after organization single sign-on (SSO) with an address on a verified domain, or after an emailed sign-in link or code that Anthropic sent to the address.

**"`amr` names the provider."** This claim is an array with a single value. `fed` covers Google, Apple, Microsoft and single sign-on alike. `otp` covers an emailed sign-in link, a sign-in code or an organization invite link. In other cases the claim is absent.

**"Both listed algorithms are acceptable."** The discovery document shows ES256 and RS256, yet an app accepts only its own setting, apart from during a switch. That setting is ES256 unless it was changed to RS256 in the Claude Console.